**What happens to output I delete to clear an async tool error?**

*Several fixes for async tool 400s in the Claude Messages API have me dropping a result or cutting blocks out of one. Since I did submit that content once, does Claude have it somewhere?*

Claude doesn't receive it. The API returns these 400 errors before it calls Claude, and whatever you drop or remove from a `tool_result` to fix the request isn't delivered. That holds for a result dropped after `was sent after the call ended` and for text removed after `cannot be mixed with other content`.

If the output still matters, hand it back as the result of a later tool call. A tool that reports the status of the work is one way to do that.